**Saved component data that does not come back**

Data written by an action or listener in the email agent demo (anthropics/claude-agent-sdk-demos) is meant to survive across sessions. When it does not, read the state update logs, which are kept in `.logs/ui-states/` under `agent/custom_scripts/`. Then compare the ID passed to `context.uiState.set` with the one passed to `context.uiState.get` and make sure they are identical. Also inspect the database itself, running the migration if needed, so that it contains the table named `ui_states`.